A workspace holds stores, a store holds text files, and a text file has a history of snapshots. That is how persistent memory is scoped in Claude Managed Agents (public beta), and the ID prefixes follow the same order. The workspace-level collection that sessions attach is a memory store, with the prefix `memstore_`. One file within a store is a memory and carries `mem_`. One snapshot, recorded for each mutation of a memory, is a memory version and begins with `memver_`.